Say a script calls your `lookup_order` custom tool and the result includes a link. On Claude Managed Agents (beta), script-based calls like this happen in sessions with async tools, and `web_fetch` cannot open the link right away. It can become eligible once Claude has read that the script finished and has afterward written out the complete URL, in a message or in a subsequent script. A result flagged `is_error: true` does not qualify. A tool that merely echoes input the script assembled does qualify.